Halfway through a pilot, a moving company points its estimate assistant at a different Claude model. Saved conversations include inventory scans that answered "in progress" and finished later. Each of those Messages API requests now returns a 400 `invalid_request_error` containing `does not support async tools`.

The request uses async tools, meaning it has the wait tool, a running result (`status: "running"`) or a late result, and the chosen model doesn't support them. There are two ways out.

One is to send the request to a model that supports async tools. The other keeps the new model: turn the async calls into ordinary calls that each have one final result, and remove the wait tool from `tools`. That second route invalidates the prompt cache from the start and can fail the prefix check when responses have thinking blocks. On a message thread, replay the edited conversation in a new create request.